`access_policies` in the Claude Office add-in is evaluated by a small set of rules. Statements OR together, and the identifiers inside one resource OR together too. When a `deny` and an `allow` both match, the `deny` wins. The first `allow` written for an `(action, resource type)` pair flips that scope to default-deny. A resource needs at least one identifier, because an empty `identifiers` array never matches. The `description` field is inert prose that appears in UI copy and telemetry and is never used for matching.